A school district's systems administrator heard from a peer about a console toggle that keeps personal accounts out of Claude Desktop. He opens the Enterprise Admin Console, goes to **Organization settings > Desktop 3P > Connection**, looks under **Desktop sign-in**, and can't find it.

The **Block other accounts after a member signs in** switch and the **Allowed organizations** row appear only for an organization that has ever turned on the switch or already has a saved list. His district has done neither. He has two other routes. With device management, he deploys `forceLoginOrgUUID`, set to the organization's ID, in a machine-level managed profile on Claude Desktop 2.37337.0 or later; earlier versions ignore the admin console when this key is set. On the network, he can use tenant restrictions to limit `api.anthropic.com` and `claude.ai` to the district's Claude organizations.